**Q: I'm new to reviewing pitch books. How does ib-check-deck tell whether the words in a deck match its charts?**

That is the data-narrative alignment step. In `ib-check-deck`, a skill in the Pitch Agent plugin of Anthropic's anthropics/financial-services repository, Claude maps each claim to the data that is supposed to support it. For a trend statement such as "declining margins", Claude checks whether the chart really moves in that direction. For a market position claim such as "#1 player", it checks whether the revenue and share data back it up. The skill says this is where decks go wrong quietly, and its example is someone who edits the chart on slide 7 and forgets the narrative on slide 4.